**One job per tool per batch of candidates (Binder Gauntlet cluster rule 4)**

The fourth rule in Binder Gauntlet's cluster guide (anthropics/life-sciences) is "One job per tool per batch of candidates." The Claude Code session never submits a separate job for each candidate binder, because loading a model costs more than scoring one more complex. It may run several jobs at the same time, but only up to the GPU quota the user states. Long steps go in the background, and meanwhile the session reads earlier results and keeps the report current.